**`WaitTool20261101` across C#, PHP and Rust**

`WaitTool20261101` is the type name that three Claude SDKs share for the wait tool of async tools on the Messages API. The wait tool is what Claude calls when nothing is left to do or say until a deferred tool result arrives. In C# the object goes in a `List<ToolUnion>`, in PHP the class is `Anthropic\Messages\WaitTool20261101`, and in Rust it is passed to `.add_tool(...)`. Each line below sets the longest single wait to 600 seconds.

```csharp
new WaitTool20261101 { MaxWaitSeconds = 600 }
```

```php
WaitTool20261101::with(maxWaitSeconds: 600)
```

```rust
.add_tool(WaitTool20261101::new().max_wait_seconds(600))
```